During a server migration, an infrastructure engineer named Lukas has two callback registrations in his Anthropic organization to deal with. He wants to inspect and edit one, and get rid of the other, all from a Go script.

Three beta methods on `client.Beta.Organization.Webhooks` in the Anthropic Go SDK act on a single organization webhook endpoint at /v1/organizations/webhooks/{webhook_endpoint_id}. `Get` reads it with GET, `Update` changes it with POST, and `Delete` removes it with DELETE. Each takes `ctx`, a `webhookEndpointID` string and a params struct:

```go
var query anthropic.BetaOrganizationWebhookGetParams
current, err := client.Beta.Organization.Webhooks.Get(ctx, keepID, query)

// changes is a filled-in anthropic.BetaOrganizationWebhookUpdateParams
updated, err := client.Beta.Organization.Webhooks.Update(ctx, keepID, changes)

var body anthropic.BetaOrganizationWebhookDeleteParams
deleted, err := client.Beta.Organization.Webhooks.Delete(ctx, oldID, body)
```

`Get` and `Update` give Lukas an `*anthropic.BetaOrganizationWebhookEndpoint`. The result of `Delete` is an `*anthropic.BetaDeletedOrganizationWebhookEndpoint`.